A product designer, Samir, is sketching a privacy settings page for a business covered by California's privacy law. He asks the legal team which choices customers are entitled to.

The `compliance-check` skill in Anthropic's Legal Productivity Plugin (GitHub repository anthropics/knowledge-work-plugins) lists five consumer rights under the CCPA/CPRA (California Consumer Privacy Act / California Privacy Rights Act):

- **Know**: request disclosure of personal information collected, used and shared.
- **Delete**: request deletion of personal information.
- **Opt out**: of the sale or sharing of personal information.
- **Correct**: request correction of inaccurate personal information (a CPRA addition).
- **Limit**: restrict use of sensitive personal information to specific purposes (a CPRA addition).

The skill adds a non-discrimination rule: a business cannot discriminate against consumers who exercise their rights. It also states that it provides no legal advice, so Samir's list should be reviewed by qualified legal professionals.